**Q: We've shipped a few releases of our plugin's slash command and reordered its arguments once. How should the command file itself keep track of that?**

Put an HTML comment in the command file. For version compatibility, the marketplace guide in the command-development skill of the plugin-dev plugin for Claude Code recommends recording four things there: the command's version, the plugin version it requires, where breaking changes are documented (a file such as MIGRATION.md), and a version history in which breaking releases are marked BREAKING. The guide's template happens to include a changed argument order:

```markdown
<!--
COMMAND VERSION: 2.1.0

COMPATIBILITY:
- Requires plugin version: >= 2.0.0
- Breaking changes from v1.x documented in MIGRATION.md

VERSION HISTORY:
- v2.1.0: Added --new-feature flag
- v2.0.0: BREAKING: Changed argument order
- v1.0.0: Initial release
-->
```